API tracing on Claude Platform was extended to the advisor tool on December 16, 2026. The advisor tool makes calls to its own model, and tracing began covering those calls. Every such call has a span named `anthropic.model_request`, which carries two pieces of information: the advisor's model and its token usage.